**`claude_insights_attribution_setting_updated`**

`claude_insights_attribution_setting_updated` is a Compliance API activity type returned by `GET /v1/compliance/activities`. It records an organization admin setting whether Smart Reports, which are aggregate analyses of the organization's usage over a date range, may be opened in the rendering that attributes findings to individual, identified members. With the setting off, no member can open that rendering. Every write is recorded, so the activity's two values are equal when the setting was written with the value it already had.